A café owner tries to bring her menu design over from claude.ai/design, and the move review tells her three files can't come along. She doesn't know which ones or whether they matter.

The review for moving a standalone Claude Design project or template to Claude lists each file and its reason under "Stays here." If she started from the Artifacts page in Claude, the list is under "Left out" instead. She then picks one of two paths. She can click "Cancel," fix the files in the standalone version, and start the review again; fixing files requires a paid plan. Or she can click the button with the file count, here "Move without 3 files," and everything else moves. Files left behind that way can't be moved later, so she should read the list first.